**Comparison: The Company Explore Page and the Public Explore Page in Claude**

Explore is the part of the Claude apps where people find artifacts (dashboards, calculators and other things made by describing them to Claude) and make their own versions. It comes as a company page and a public page, and the two differ in audience, contents and what a copy carries. This comparison reflects the beta announced on December 9, 2026.

| | Company page | Public page |
|---|---|---|
| Who it is for | Companies on Team and Enterprise plans, each with its own page | Anyone, but it isn't available in the EU or UK |
| What appears | Only artifacts the viewer can already open | Featured artifacts chosen by Anthropic |
| What a copy holds | May include the original's files and any saved data the copier can see | No saved data |
| Anthropic's caution | Check what's in an artifact before sharing it | Check what an artifact can access before connecting accounts |

The two cautions are aimed at different people. On a company page the advice is for the creator, because a coworker's version may take files and visible saved data along with it. On the public page it is for the visitor, because Anthropic says it hasn't verified everything these artifacts do. A public original still belongs to the person who made it.

Anthropic said it wanted the public page to feel like a small exhibition, which is why it picked each featured artifact itself. It started with work from people at Anthropic and a few creators it invited.

Browsing the public page at claude.ai/explore needs no login. Choosing "Make your own" and describing the changes does require a Claude account, but no coding.